`trace`, `context` and `propagation` from `@opentelemetry/api` each take one global registration in a full OpenTelemetry setup for the Anthropic TypeScript SDK. `trace.setGlobalTracerProvider` installs the tracer provider, which must be registered before the first SDK call that should be traced. `context.setGlobalContextManager` installs the context manager that lets SDK spans nest under yours, and `propagation.setGlobalPropagator` installs the propagator that the SDK uses to send trace headers.

```typescript
import { context, propagation, trace } from "@opentelemetry/api";

// provider is a TracerProvider from @opentelemetry/sdk-trace
trace.setGlobalTracerProvider(provider);
context.setGlobalContextManager(new AsyncLocalStorageContextManager());
propagation.setGlobalPropagator(
  new CompositePropagator({
    propagators: [new W3CTraceContextPropagator(), new W3CBaggagePropagator()],
  }),
);
```